BillingMart's MCP server, according to its Claude marketplace listing, has several key features. It creates draft invoices and estimates, finds clients, and reviews invoice statuses and payment records. The listing also names managing recurring billing, tracking time, expenses and mileage, and accessing accounts receivable, accounts payable and financial reports.